To get a clear job description drafted by Claude for a free LinkedIn posting, a user first provides or confirms the basics of the role. Claude works from the job title and the company, from the location, workplace type and employment type, and from the responsibilities and skills. Gathering these details and turning them into a draft is how the LinkedIn Hiring Pro plugin in the Claude marketplace begins.